**Log files of Claude Desktop on 3P**

The logs directory of Claude Desktop on third-party (3P) contains these files:

- `main.log` records application and configuration-validation events.
- `ssh.log` records SSH connection events.
- `cowork_vm_node.log` records sandbox VM activity.
- `claude.ai-web.log` records renderer events.
- `mcp.log` and `mcp-server-<name>.log` record MCP (Model Context Protocol) connection events.